`bin/publish-npm` in the anthropic-sdk-typescript repository is only for the `Create releases` GitHub workflow, the action used for manual releases of packages from the Anthropic SDK for TypeScript repository. CONTRIBUTING.md is direct about it: "Don't publish from your own machine." The restriction holds even with an `NPM_TOKEN` set in the environment.